**Q: I'm new to this and adapting the stakeholder example from the Claude Cookbook. Do the inputs need to be JSON or dictionaries or something?**

Plain strings are enough. In the Python notebook "Basic workflows" (December 19, 2024), the `parallel()` helper runs one prompt over a list of inputs concurrently, and the stakeholder example gives it four multi-line strings. Each one holds a group name followed by three bulleted concerns:

```python
stakeholders = [
    """Customers:
    - Price sensitive
    - Want better tech
    - Environmental concerns""",
    """Employees:
    - Job security worries
    - Need new skills
    - Want clear direction""",
    """Investors:
    - Expect growth
    - Want cost control
    - Risk concerns""",
    """Suppliers:
    - Capacity constraints
    - Price pressures
    - Tech transitions""",
]
```

Each string is appended to the shared prompt after `Input:` and sent as its own LLM call. The notebook's code is a sample, not production code.